Age assurance on Claude, Anthropic's consumer product, includes a check that can happen after an account already exists. When Anthropic detects signals that a user may be under 18, it asks that person to verify their age. The user cannot continue using Claude until the verification is done, since the product is only available to people over 18.